Unlinked organizations in Anthropic's Verification Portal leave a company with two ways to accept the terms for offering zero data retention (ZDR) on Claude to its own customers. It can keep the organizations separate and have an admin accept in each one. Alternatively, it can check for reasons to wait, link them at https://portal.anthropic.com/linked-accounts, and accept once. The choice should be made up front, because a company can't undo a link itself.